`display_name`, the required one-line name of a Claude Tag Bundle credential, can be up to 255 characters long. Its unit differs from that of the credential's other text fields, whose lengths the Claude Tag API measures in bytes: 512 for `username`, 8,192 for `password`, 65,536 for `key`, and 128 for each `path_prefixes` entry. A name longer than 255 characters returns `400` with no error code. The API is a beta available to Claude Enterprise organizations only.